**Q: The terminal where I left `claude remote-control` running shows this. Is my connection already dead?**

```text
Remote Control could not renew this computer's connection: claude.ai did not accept the sign-in it uses. Run `claude /login` to sign in again. The connection keeps working for about 26 hours; if it still cannot sign in then, it stops.
```

Read the last sentence. It states how much longer the current credential works, about 26 hours in your case, or it says that the credential has already expired. Claude Code prints this warning in the terminal running `claude remote-control` when that server can't use your claude.ai login to renew its connection's credential ahead of expiry. Signing in as instructed addresses it.